A samplesheet, an output directory and a genome are the three pipeline parameters in the minimal run shown by Anthropic's Bio-Research plugin. In its nextflow-development skill, they are set to `samplesheet.csv`, `results` and `GRCh38`, and they follow the version flag and the Docker profile. Put together, they form the minimal invocation of version 3.22.2 of nf-core/rnaseq:

```bash
nextflow run nf-core/rnaseq -r 3.22.2 -profile docker --input samplesheet.csv --outdir results --genome GRCh38
```